An operations engineer named Dana notices outbound API calls from her team's TypeScript agent that never show up in the spending dashboard. The dashboard is built by reading every message the agent streams, and she suspects it is dropping events.

Nothing is being dropped if those calls come from `getContextUsage()` in the TypeScript Agent SDK. That method's `detail` argument defaults to `'full'`, and in that mode Claude Code counts each context category by sending token-counting API requests. Those requests don't appear in the message stream, so cost tracking that reads the stream won't see them. On the Anthropic API, token counting isn't billed. If Dana wants the requests gone altogether, the team can call `getContextUsage({ detail: 'summary' })` on Agent SDK v0.3.257 or later, which sends none and returns approximate per-category numbers.